Risk Assessment is a 600-900 word section of the report assembled in Task 5 of the initiating-coverage skill, from Anthropic's anthropics/financial-services repository. It identifies 8-12 risks and describes each in 50-100 words. The risks are organized by category, with 4-6 company-specific risks, 3-4 industry/market risks, 2-3 financial risks and 2-3 macroeconomic risks.